Fallback credit and mid-conversation tool changes are two Claude Platform features that shouldn't be counted on when Claude Fable 5.2 or Claude Mythos 5.2 runs on Amazon Bedrock. Anthropic's docs don't list either model on Bedrock for these features. Bedrock serves both models only through the `bedrock-runtime` endpoint, so their support there can't be inferred from what Bedrock offers in general.